# Worked example: reading a hooks note in Claude Code

Priya uses Claude Code v2.1.296. She installed a plugin from her team's marketplace and another from a second marketplace, and both manifests say `"name": "hello-plugin"`. She enabled both, and her organization's managed settings turn on neither. The team copy defines hooks in `hooks/hooks.json`, but those hooks aren't running.

She starts from the rule that Claude Code allows one registration per manifest name. A single plugin called `hello-plugin` gets to register its `hooks/hooks.json` hooks, and a single plugin with that name gets to load a hooks module. The plugin that does so holds the name. With no managed copy involved, the holder is whichever copy loaded first.

To learn which one that was, she runs this in her session:

```text
/plugin
```

On the **Errors** tab she finds a note listed for the team copy. It starts with `Its hooks.json hooks do not run` and goes on to name the copy from the second marketplace as the holder. Opening the team copy's details shows her the identical note.

Had the left-out item been a hooks module, the wording would have started with `Its hooks module does not load`. A colleague checking the same setup on a release before v2.1.296 would find neither message, since the note requires that version or a later one.

Priya now knows which copy to disable before running `/reload-plugins`, which registers the team copy's hooks.